A quiz show's unaired questions are attached to Claude chats as text files, and the production's developer wants her screening service to see the file contents as well as the typed message. Her first parser expects one plain string per message.

In Inference hooks (Claude Enterprise organizations only), Anthropic posts a prompt frame to an AI security server, which allows or denies the request before inference. Its `messages` array is the transcript up to the current model call. Each entry has a `role` and a `content` array of typed blocks:

```json
{
  "role": "user",
  "content": [
    { "type": "text", "text": "Summarize the attached report." },
    {
      "type": "attachment",
      "file_name": "q2-report.txt",
      "media_type": "text/plain",
      "size_bytes": null,
      "text": "Q2 revenue grew 14% quarter over quarter..."
    }
  ]
}
```

Her code loops over `content` and checks each block's `type`. An attachment's `text` holds its content when available, and `size_bytes` may be null.